Two latency changes may each shorten the wait on a Claude API workload when tested alone, yet those separate results do not establish what the pair does together on a given model, effort level and thinking setting. Until the exact setup has itself been measured, it is not counted. A measured latency search, which weighs many changes on an eval, holds every stack of changes to this rule.